InHeat customers in the European Union who manage buildings, apartments and controllers in InHeat Admin can put questions about them to Claude through a plugin. That access is read-only, so Claude answers questions about these things without changing them. The plugin that provides this is called InHeat Control, and it appears among the plugins on the Claude marketplace at claude.com.